**Q: "Encryption key configured." just appeared in our Claude Enterprise settings. From what moment is data under our key, and is there anything left for me to do?**

A customer-managed encryption key (CMEK) on Claude Enterprise protects data written from the time the key is added onward. Click **Done** to finish the dialog.

The remaining task is communication. Adding the AWS KMS key turns off or changes some features for every user in the organization, so tell your users which features changed. Keep the key in place as well: it can't be removed or replaced, and if it is deleted, Anthropic can't recover the data it protects.